The Artifacts tab in a personal Claude account is included in a migration to a Team or Enterprise organization, as long as artifacts are available to you in that organization. Each artifact arrives as a private copy with a new link. As a result, old links and the previews inside moved chats may report that you no longer have access. Some kinds are excluded: Claude Data artifacts, other artifacts that store data, and a few other types don't move.